After a rebrand, an IT administrator at a design studio has to make the studio's mail go out from its new web address and drop the old one. The studio sends through Mailtrap, and she wonders whether her AI assistant can handle the change or only write messages.

The Mailtrap MCP (Model Context Protocol) server, a plugin listed in the Claude marketplace, has four tools for sending domains, meaning the domains that email is sent from:

```
list-sending-domains
get-sending-domain
create-sending-domain
delete-sending-domain
```

She can start with `list-sending-domains` to see which domains exist and use `get-sending-domain` to look at a particular one. `create-sending-domain` adds the new domain, and `delete-sending-domain` removes the old one. The Mailtrap listing shows these four tools for domains: list, get, create and delete.